**How to Check an Email Thread Logged by `crm-autopilot`**

The `crm-autopilot` skill in Anthropic's Small Business plugin has an email path that records a thread in HubSpot as an activity. The skill's rules give five things to check on such a record.

1. **The contact lookup.** The skill searches HubSpot contacts by `email`, its primary identifier for lookup and deduplication. The match is exact but ignores letter case. If a contact has to be created, `email` is always set.

2. **Any ambiguity.** During ambiguity resolution the skill displays `firstname`, `lastname` and `company` to the user. The property it uses to associate a contact with deals and activities is `hs_object_id`.

3. **The deal.** The skill fuzzy-matches `dealname` against the topic of the email, meaning that it looks for an approximate match, and it shows the deal name to the user. It also reads the deal's associated contacts to determine whether recent email participants are on the deal.

4. **The activity fields.** The record is an Email engagement, type `EMAIL`. The field `hs_email_subject` holds the thread subject, and `hs_timestamp` holds the time of the latest message. The field `hs_email_text` holds a summary, not the full thread.

5. **The associations.** Every activity must be associated with the deal and with at least one contact. When a contact is created on the fly while the activity is being logged, the skill associates it with the deal in the same operation, so that the activity shows up on both the contact timeline and the deal timeline. During activity logging, a person is associated with the deal only if that person actually participated in the email thread or meeting.